A vice president of sales wants an account manager on the ground in a new country next quarter and assumes that tax is not an issue until the company has a subsidiary there. The `international-expansion` skill in the employment-legal plugin of Anthropic's claude-for-legal repository has Claude flag permanent establishment (PE) risk for exactly this case. The flag applies when roles include sales, business development, account management, or anyone with authority to negotiate or sign contracts on the company's behalf. Its template reads:

> PE Risk: [Role type] may create a taxable permanent establishment in [country] even before a legal entity exists. This is a tax question, not an employment question. Tax counsel must assess before the first hire.

The account manager role therefore goes to tax counsel for assessment before anyone is hired.